A freelance illustrator on a Pro plan set up several repeating Claude jobs on her desktop computer months ago. She would like them to run in the cloud, and she has started copying each prompt into a document so she can rebuild them one by one.

The rebuilding is unnecessary on her plan. On Pro, Max, and Ultra plans, Claude Cowork scheduled tasks created on a person's computer move to the cloud automatically. The same happens on Team and Enterprise plans when Cowork in the cloud is turned on.

Clicking "Scheduled" in the left sidebar shows her tasks along with upcoming and past runs. One caution applies: tasks created in Dispatch that are still on the computer stop running when Dispatch turns off for the account.